A system administrator manages Linux hosts whose debugging settings differ from machine to machine. He worries that a confined program could attach to a less restricted helper process and borrow its abilities, and he asks whether he must first tighten the kernel's tracing setting everywhere.

Anthropic Sandbox Runtime (srt) does not depend on that setting for its seccomp boundary. srt's seccomp syscall filter blocks Unix socket creation for the user command, but several processes run without it: the init of bwrap (bubblewrap), the shell wrapper, and the socat network helpers.

The user command runs in a nested PID namespace, which ensures it cannot see or address any of those processes. Since the unfiltered helpers are not reachable via `ptrace` or `/proc/N/mem`, the seccomp boundary stays intact regardless of `kernel.yama.ptrace_scope`.